A board member reviewing an automation budget asks two things: did the work improve the number that matters most, and what stops it from growing further? Rob Richardson, VP of Product at the solar installer Freedom Forever, answered both about his company's agents on Claude Agent SDK. On results, he said: "Installation timelines are our most important metric, and we've never had faster timelines and better quality," adding, "I know Claude and our agent system is affecting that." On limits, he pointed to his own team's work of opening up more workflows and going deep enough on each to remove substantial load from teams. In his words, "The limitations are on us building more tools and capabilities, not the agent's ability to orchestrate and make decisions."